**Setting up a customer's own bucket and key for Enterprise Frontier Safeguards**

On Claude Platform, "Set up a customer's own bucket and key" is the setup process for a customer-held bucket and key with Enterprise Frontier Safeguards (EFS). It covers three things: the bucket, the key, and the linked workspace. A linked workspace is a workspace tied to one customer's user profile. The Admin API refers to registered buckets as External Storage. Order matters when the customer uses a key: send no request through the workspace, even a test request, until the key is attached.